Anthropic's self-check for vulnerability reporters, offered as a practical tip in "Preparing your security program for AI-accelerated offense," is to close the editor and explain the bug from memory before sending the report. Anthropic states the test as follows: "If you cannot describe what goes wrong without referring back to the model output, you do not understand it well enough to report it."